**Stale attachments in a feed-based inventory**

An inventory built from Claude Tag's Activity Feed events can end up showing Bundles attached to a Slack channel that no longer exists. This happens when the code waits for `ccr_agent_proxy_profile_unbound` before clearing an attachment. Channel removal detaches the Bundles without producing per-Bundle events, so the code should also clear every attachment for a channel when it sees `ccr_agent_deleted`. These events cover changes in claude.ai and in the Claude Tag API, a beta for Claude Enterprise organizations.